Hoping that the very strongest Claude model might also prove cheapest, the developer of an astronomy-paper summarizer adds it to the top of her cost comparison.

In a model × effort grid, rows are tiers and columns are effort notches. A frontier tier above the default top row, where one exists, belongs outside that grid as an extension. It has repeatedly priced above the top row's medium-effort cell, and in one measured migration it cost about 7× the eventual winner. She should treat it as a quality probe rather than a cost candidate.

The call is made per workload by the cost-plausibility screen, which projects a tier's low-effort cost. A tier moves out only when no projection within the error band brings its low cell under the next tier down's medium cell, and no token-economy evidence suggests it closes that gap. When in doubt, the tier stays in the grid.